**Short job, long job: what changes for the Anthropic SDK under WIF**

Two GitHub Actions jobs reach the Claude API through Workload Identity Federation (WIF), under a rule whose `token_lifetime_seconds` is `600`. One finishes in a minute, and the other works for an hour. Their Python client code is identical and contains no credentials, because the federation settings come from the job environment:

```python
import anthropic

client = anthropic.Anthropic()
message = client.messages.create(
    model="claude-opus-5-6",
    max_tokens=1024,
    messages=[{"role": "user", "content": "Hello, Claude"}],
)
print(next(block.text for block in message.content if block.type == "text"))
```

*The one-minute job.* An earlier step has written GitHub's identity token to the path in `ANTHROPIC_IDENTITY_TOKEN_FILE`. The first request prompts the SDK to exchange it, and the Anthropic access token that comes back is cached. One fetch is enough.

*The one-hour job.* The access token will not last, so the SDK renews it on its own ahead of expiry, rereading the identity token file each time. A GitHub-issued token, however, expires about 5 minutes after issuance, and a file written once at the start goes stale. Fresh tokens remain obtainable, as `ACTIONS_ID_TOKEN_REQUEST_URL` is valid until the job ends. The job has two remedies:

1. Keep the file current by rerunning the fetch step periodically or by wrapping it in a background loop.
2. Drop the file path and hand the SDK a token provider that calls `ACTIONS_ID_TOKEN_REQUEST_URL` itself.

*If the long job is written in Java.* The second remedy is not available there, so a Java job relies on the first and keeps rewriting the file.